File mounting in Claude Managed Agents (beta) places an uploaded file inside a session's sandbox so the agent can read and process it. It takes two steps: the file is uploaded with the Files API, and the returned `file.id` then becomes the `file_id` of a session resource. In the Python SDK:

```python
file = client.files.upload(file=Path("data.csv"))

resources = [
    {"type": "file", "file_id": file.id, "mount_path": "/data.csv"},
]
```

The `resources` list is passed when the session is created. On Amazon Bedrock this sequence does not apply, since sessions there get files without the Files API.